In a busy repository, a team may want Claude Code Review on selected pull requests only, or only after a pull request is ready. On-request reviewing covers both needs: a developer with write access comments `@claude review` to get a review, or `@claude review always` to have subsequent pushes reviewed too (not for drafts or fork pull requests). An Owner or Claude Ship admin enables this by setting the repository's **Review runs** to **Manual (@claude review)**.